An operator who decides that a Claude Managed Agents (beta) agent should no longer launch workflow runs can change that for future sessions only. Every session takes a copy of the dynamic workflows setting at creation, and later edits to the agent don't reach it. On the agent, the off state lasts until some update enables the feature again. Sending `null` won't produce it, as `null` restores the enabled default. The request that does is an `agents.update()` carrying `workflows: {"type": "disabled"}`.